An old script pinned to `claude-3-5-sonnet-20240620` gains nothing on the Claude API by moving to `claude-3-5-sonnet-20241022`, since Oct 28, 2025 retired both versions of Claude Sonnet 3.5. Earlier IDs are unavailable too: Jul 21, 2025 was the retirement date for `claude-3-sonnet-20240229` (Claude Sonnet 3), `claude-2.1` (Claude 2.1) and `claude-2.0` (Claude 2.0). Claude Platform on AWS, Microsoft Foundry and Anthropic-managed Claude Models on Google Cloud match the Claude API's dates, while Amazon Bedrock and Google-managed Claude Models on Google Cloud determine their own.